**Q: Publishing is Open in our Claude org. So a member's plugin is live the second they hit publish?**

Not always. **Open** is the value of the **Publishing** setting (under **Policy** in **Organization settings**, on Team and Enterprise plans) that lets members publish plugins to the organization without a reviewer's approval. It removes the human review step, but a security scan can still stand in between. Where your organization scans what members publish, the plugin goes live only after that scan passes. If you want a person to approve each plugin first, choose **Requires review** for **Publishing** instead of **Open**.